The MCP client that Amara wrote fetches the output of each background job and then forgets about it, counting on the server's retention timer to tidy up.

SEP-1686 (Tasks, created 2025-10-20), a historical record of the experimental tasks feature in the `2025-11-25` Model Context Protocol specification, advises against that habit for tasks containing sensitive data. Requestors, the parties sending requests, SHOULD delete such tasks promptly instead of relying solely on `keepAlive` expiration. `keepAlive` is the retention time in milliseconds after completion. The receiving server may override it, report `null` for unlimited, and only MAY delete after it elapses. Amara's client would send:

```json
{
  "jsonrpc": "2.0",
  "id": 6,
  "method": "tasks/delete",
  "params": {
    "taskId": "786512e2-9e0d-44bd-8f29-789f320fe840",
    "_meta": {
      "modelcontextprotocol.io/related-task": {
        "taskId": "786512e2-9e0d-44bd-8f29-789f320fe840"
      }
    }
  }
}
```

The server may still reject the request or not support deletion. The draft specification moves tasks into the `io.modelcontextprotocol/tasks` extension (SEP-2663).